Two engineers at a logistics firm disagree in a code review. Tomás is connecting an assistant to a partner's parts catalog over the internet and wants listings delivered in pieces. Wen runs a similar integration entirely on her laptop and argues that splitting up lists is pointless when nothing crosses a network.

Both integrations use the Model Context Protocol (MCP), and its pagination feature, which lets a server return list results in smaller chunks, is relevant to both. The MCP specification (version 2026-07-28) calls pagination especially important when connecting to external services over the internet, which is Tomás's case. It is also useful for local integrations such as Wen's, because it avoids performance issues with large data sets. Either server paginates the same way: it returns a page of results and adds `nextCursor` when more results exist.